**Specification: a shared approval queue for member requests in Claude Enterprise**

**Purpose.** Members can ask for a higher spend limit and can request connectors. This internal tool gathers both kinds of request into one list where an administrator decides them, using a single Enterprise Admin API key.

**Loading the queue.** Increase requests come from the Spend Limits API with `read:spend_limits`, which also reports the limit currently applied to each member. Connector requests come from the Connectors API, which is in beta, with `read:connectors`. That scope also supplies the organization's connectors, existing blocks, and what each custom role allows.

**Showing who is asking.** Admin API user management has two scope pairs. The pair `read:members` and `write:members` handles members, invites, and roles, while `read:rbac_groups` and `write:rbac_groups` handle groups. The queue looks up the requester, along with roles and their permissions, through `read:members`. It finds group membership through `read:rbac_groups`.

**Recording a decision.** `write:spend_limits` approves or denies an increase request and can set or clear a per-user limit directly. `write:connector_requests` approves or denies a connector request and can set or remove blocks.

```text
read:spend_limits    write:spend_limits
read:connectors      write:connector_requests
read:members         read:rbac_groups
```

**Alternative considered.** `read:compliance_org_data` can call every Connectors API `GET` endpoint (beta), so it could stand in for `read:connectors`. It was rejected for two reasons. It works only while the Compliance API is on, and it brings access the queue has no use for: organization metadata (names, types, roles, groups), effective settings, security posture, and every Plugins API `GET` endpoint.